`anthropic.ToolUseBlock` is the content block variant that represents a tool call in a Claude Go SDK response. A type switch on `block.AsAny()` matches it, and its arguments are then unmarshaled into a struct whose `json` tags name the tool's input properties.

```go
switch variant := block.AsAny().(type) {
case anthropic.ToolUseBlock:
    var in struct {
        A int `json:"a"`
        B int `json:"b"`
    }
    if err := json.Unmarshal([]byte(variant.JSON.Input.Raw()), &in); err != nil {
        log.Fatal(err)
    }
}
```

After this, `in.A` and `in.B` hold the values from the call.